Path A of the design step in rfq-to-quote, a Claude for Manufacturing skill, covers lines that have text specs only and no drawing. The model is built from the text with every dimension labelled `from_text`, and the result is a ROM, never a firm quote. On the customer document it appears as budgetary, with nothing about how it was estimated. A request to send a path A line as a firm quote is declined: a firm quote needs a drawing, and the drawing re-runs step 7.